An application runs a lookup tool, adds a line such as "now summarize this in a table" to the tool's output, and returns everything to Claude in one `tool_result` block. Claude then declines to proceed, or asks the user whether those directions should be followed. On the Claude API, this pattern most likely means the developer's instructions traveled inside the tool result, and Claude flagged them as possible prompt injection because it treats instructions found there as potentially untrusted.